**Q: I log every result from a long TypeScript Agent SDK run. Is there a way to detect that one went missing?**

Yes, with Agent SDK v0.3.268 or later. Each `SDKResultMessage` has a `result_index`, its position in the run's delivery order. Numbering starts at 0 and spans every result the process writes, and both success results and error results carry the field.

Loss is detectable because a result uses up its number even when its write fails. If your log shows indexes 0, 1 and 3, the result numbered 2 was lost.

```typescript
if (message.type === "result" && message.result_index !== undefined) {
  if (message.result_index > expected) console.warn("result lost");
  expected = message.result_index + 1;
}
```

Here `expected` is your own counter, initialized to 0.